Three people at a travel-insurance startup describe the same Claude API claims helper differently. The product manager says it feels quick, support says some customers wait far too long, and an engineer remembers a rare request that crawled. Each is looking at a different slice of requests.

Latency percentiles name those slices. The p50, also called the median or typical request, is the middle one: half of requests are faster and half are slower. The p90 covers the slowest 1 in 10, which is closer to what support hears about. The p99 covers the slowest 1 in 100, the engineer's rare case, and it needs many tasks to measure reliably. Before changing anything in the claims helper, the team picks which percentile the optimization should improve.